**`"mobile"`, `"desktop"`, `"web"`, `"cli"`, `"ide"`: decoding `source.client`**

`source.client` in an Inference hooks request (Claude Enterprise organizations only) has five known strings:

- `"mobile"`: an app on a phone or tablet
- `"desktop"`: a desktop app
- `"web"`: a page in a browser, a phone's browser included
- `"cli"`: a command-line tool
- `"ide"`: a code editor extension

The set might grow. When the AI security server that returns your allow or deny verdicts meets a string it doesn't recognize, it should handle the field as if it were `null`.